**I remember a McKinsey number in Anthropic's finance agents piece, something like a 20 percent productivity bump in fraud work. Is that right?**

The figure was much larger. In "Building AI agents for financial services," dated October 30, 2025, Anthropic cited McKinsey research showing that financial institutions adopting AI agent workflows in fraud detection could generate productivity gains of two hundred to two thousand percent. The estimate is McKinsey's rather than Anthropic's own measurement, it applies specifically to fraud detection, and it describes what institutions could generate, not a result guaranteed for any one firm. Anthropic used the 200 to 2,000 percent range to support its point that agents were moving beyond pilot programs.